`task-budgets-2026-03-13` is the beta header required for task budgets, the Messages API feature that gives Claude an advisory token allowance for an agentic loop on supported models. In the Python SDK, the header value goes in the `betas` list of a `client.beta.messages.stream` call, alongside the `task_budget` object:

```python
client = anthropic.Anthropic()

with client.beta.messages.stream(
    model="claude-opus-5-6",
    max_tokens=128000,
    output_config={"task_budget": {"type": "tokens", "total": 64000}},
    messages=[
        {"role": "user", "content": "Review the codebase and propose a refactor plan."}
    ],
    betas=["task-budgets-2026-03-13"],
) as stream:
    response = stream.get_final_message()
```